**How do I find out when Anthropic has finished approving our Linked billing app? I'd like to send the customer announcement right after. We pay for the Claude API by invoice, no prepaid credits.**

You won't be waiting for an approval. With invoiced billing, Anthropic doesn't review the app, so publishing and going live are the same moment. In the Claude Console, click **Publish app**, then click **Publish app** in the dialog box that opens. The app is live from that second click, and any eligible customer can link to it.

Have the announcement ready beforehand, and make sure client authentication is set up, since publishing requires it. Linked billing runs on Claude Platform OAuth, a beta service whose behavior can change.